**Where `WithAPIKey` lives in the Anthropic Go SDK**

*Setting up a fresh module for Claude Managed Agents. I typed `anthropic.WithAPIKey` from memory and I'm not sure of the import paths either. Help?*

`WithAPIKey` is a client option, and client options come from a separate `option` package. Both import paths include `/v2`, because the SDK's module path ends in `/v2`. Add the module first:

```bash
go get github.com/anthropics/anthropic-sdk-go/v2
```

Then import the main package and the options package:

```go
import (
    "github.com/anthropics/anthropic-sdk-go/v2"
    "github.com/anthropics/anthropic-sdk-go/v2/option"
)

client := anthropic.NewClient(
    option.WithAPIKey("your-api-key"),
)
```

Use that option only when you must inject a specific key. For local development, prefer a plain `anthropic.NewClient()`, which resolves credentials from the environment and keeps the key out of your code.